At a moving-quote comparison service, the error handler reports every failed identity check to Claude as though the customer had refused. The developer wants a separate answer for cases where something simply broke.

Connector sign-up with Claude, part of the beta for signing in with Claude, has one: `error=server_error`. It applies when your sign-in request to `auth.claude.com`, the request that asks who the person is, fails for a reason other than `access_denied`.

It isn't the first response, though. Hold on to the authorization request that Claude sent your server and offer the customer a chance to try again. If the second attempt fails too, redirect the browser to the `redirect_uri` from Claude's request, carrying `error=server_error` and Claude's `state`. Check the clock first, since Claude refuses a redirect for a request that you saved more than 30 minutes earlier.